**Q: I always double-tapped ESC to kill background agents in Claude Code. Now I hit ESC and they keep going. Bug?**

That behavior was a deliberate change. Claude Code 2.1.47 (February 18, 2026) made `ctrl+f` the way to kill all background agents, replacing the double press of ESC. From that version, pressing ESC cancelled the main thread while background agents continued to run, which gave you separate control over the two. So ESC interrupted the main conversation, and `ctrl+f` ended the background work. The release notes for 2.1.49 (February 19, 2026) described the Ctrl+F keybinding for killing background agents as having a two-press confirmation, so on that version a single press only started the confirmation.